During long training webinars on Zoom, two assistants take turns typing what the speaker says, and the host wants her Windows app to hand the job from one to the other. In the Zoom Meeting SDK for Windows, the host controls who may type manual captions with `IClosedCaptionController::AssignCCPrivilege(userId, assign)`. The boolean `assign` is true to grant the privilege and false to remove it. A `userId` of 0 means the current user, so `AssignCCPrivilege(0, true)` lets the host take the role herself. The Zoom plugin's example wraps the call and reports the resulting `SDKError`.

```cpp
void assignCaptionPrivilege(unsigned int userId, bool assign) {
    if (!g_captionController) return;  // the IClosedCaptionController*

    SDKError err = g_captionController->AssignCCPrivilege(userId, assign);
    if (err == SDKERR_SUCCESS) {
        std::cout << "Caption privilege "
                  << (assign ? "assigned to" : "removed from")
                  << " user " << userId << std::endl;
    } else {
        std::cerr << "Failed to assign caption privilege: " << err << std::endl;
    }
}
```